Admin rights control both stages of linking an internal organization (the one for staff use of Claude) for Enterprise Frontier Safeguards (EFS, in beta). To make the link, a person must be an admin of the organization carrying customers' traffic and of every organization being linked to it. Once the link exists, changes in the Verification Portal are limited to people who are admins of all the linked organizations.